A person who has just installed Claude for Outlook and sees no way to open it has two things to try, in order. First, they select or open an email and check the spot where their particular Outlook client shows the Claude button. Second, if there is still no Claude button, they restart Outlook, because desktop Outlook does not always display the add-in immediately.